Reviewing the dependency tree of a desktop note-taking app, a developer finds three Anthropic entries although the build file names only one. She wants to know which one holds the code and whether the bundled networking library can be left out.

The Anthropic Java SDK for the Claude API consists of three artifacts: `anthropic-java-core`, `anthropic-java-client-okhttp` and `anthropic-java`. The last is what her Gradle line installs:

```kotlin
implementation("com.anthropic:anthropic-java:3.27.0")
```

`anthropic-java` has no logic of its own. It depends on the other two artifacts and exposes their APIs, which explains the extra entries. The core artifact carries the SDK logic without depending on OkHttp, while the OkHttp artifact does depend on it. This split lets an application replace the SDK's default HTTP client without pulling in unnecessary dependencies. To do so, she would swap `anthropic-java` for `anthropic-java-core` and supply a client herself.